# Decision guide: how to start a line in Claude Code agent view

The dispatch input of agent view (`claude agents`, research preview) starts background work, and what you type decides which kind.

| You want | Type |
| :- | :- |
| A custom subagent as the session's main agent | Its name as the first word, or `@<agent-name>` anywhere |
| A session in a particular repository | `@<repo>` |
| A shell job with no Claude session | `! <command>` |
| A recurring workflow | A skill or your own command, `/<command>` |
| The session already handling a pull or merge request | `#1234` or the request's URL |
| Different settings for upcoming sessions | `/model`, `/effort` or `/fast` |

**Subagent or repository.** When one `@name` fits both a subagent and a sibling repository, the subagent wins. A prompt that merely begins with a subagent's name also dispatches that subagent. Use `@` when you mean it, and open with another word when you do not.

**Shell job.** It gets a row that you can attach to, watch and detach from.

**Skill.** Skills, your own commands and prompt-expanding built-ins such as `/init` become a new session's first prompt. Packaging a repeated task as a skill saves retyping it.

**Request number or URL.** If a session is already working on that request, Claude Code selects its row and dispatches nothing new. Any other URL filters to the session whose first prompt contained it.

**Commands that stay in agent view.** `/model`, `/effort` and `/fast` apply to sessions you dispatch next, and the last two require v2.1.299 or later. `/login`, `/logout`, `/exit`, `/quit` and a bare `/resume` (the past-session picker) also run here. A built-in that shows `isn't available in agent view` did not run and must be entered after attaching to a session.